**Q: Sometimes I hand Claude an Addepar export myself when running the alts-brief skill in Claude for Financial Advisors. My guess is that it gets compared by the same rules as live platform data. Is that so?**

A: Yes. An export the advisor hands over follows the same four-case order for choosing a figure, the same test for whether two positions are one fund, and the same comparison by as-of date that apply to reads, the live pulls from a connected platform. The difference is in the labeling. Figures from the export are labeled as that platform's export, for example "per the Addepar export", and not as a read. The platform's entry in the brief's Sources still reports what its own read returned.